As its first coding step, called Phase 1, the coding agent building the Canopy project management app must write out the exact Zod schemas that its specification provides. They go into `shared/src/schemas/` as `common.ts`, `project.ts`, `issue.ts`, `sprint.ts`, `board.ts`, `comment.ts` and `search.ts`, with an `index.ts` that re-exports them. Beside that folder, `endpoints.ts` maps each route's method, path and request/response schemas, while `types.ts` derives its types through `z.infer<>` rather than by hand. These instructions appear in `prompts/canopy/BUILD_PLAN.md`, part of Anthropic's archived AWS re:Invent 2025 demo repository.